**The legacy memory toggle in Claude**

The memory toggle is the switch that turns on Claude's legacy memory, an older memory-from-chats experience that a small number of Team and Enterprise organizations still use. It is found in Settings > Your Claude, or in Settings > Capabilities in the older Settings layout. With memory on, Claude builds a summary of past chats and uses it as context in new ones. On an Enterprise plan, a member can switch it on individually only when an Owner has enabled memory for the organization.